**Resources and triggers of the plugin-settings skill**

The plugin-settings skill in Anthropic's plugin-dev toolkit for Claude Code plugins ships with 3 examples: a read-settings hook, a create-settings command and templates. It also has 2 reference docs, parsing-techniques and real-world-examples, and 2 utility scripts, `validate-settings.sh` and `parse-frontmatter.sh`. Trigger phrases, the wordings that cause the skill to load, include "plugin settings", "store plugin configuration", ".local.md files", "plugin state files", "read YAML frontmatter" and "per-project plugin settings".